The `ant` CLI, Anthropic's command-line client for the Claude API, assembles request bodies differently from `curl`. With `curl`, the JSON body is written by hand. With `ant`, the body comes from typed flags or from YAML supplied on stdin. The CLI also understands an `@path` reference, which inlines the contents of the named file. That reference works inside stdin bodies and inside structured flag values.